`/install <plugin>` does not exist in Claude Code. Typing it in a session returns `Unknown command: /install`. Installation goes through the `/plugin` command, with the plugin name followed by `@` and its marketplace, the catalog Claude Code installs it from. At the Claude Code prompt, type:

```text
/plugin install <plugin>@<marketplace>
```